A build-history tool at a streaming media company logs which code each plugin pre-import check for Claude Enterprise examined. Its branch column is often empty, and the developer suspects a bug.

The values come from the Plugins API's marketplace validation report (Claude Enterprise only). There, `ref` names the branch that was read, and it is `null` in three cases: no branch was named and the default branch was read, a commit SHA was given, or an archive was validated. Empty cells are expected in those cases.

`commit_sha` identifies the commit that was validated, so the tool should log it too. With `validate_archive` it carries a caveat. For a `.zip` downloaded from a Git host, it is the commit the host wrote in the ZIP file's comment field, if there is one, and it is not verified. The tool should label archive commits as unverified.